Anthropic's description of its on-demand webinar "Evals for AI Agents: How Product Builders Get the Most Out of Every New Model" states the problem that the session addresses: "Most teams shipping AI agents can't tell whether a new model actually improves their product." The claim is Anthropic's own, and it introduces a session by the company's Applied AI team on evaluating agents.